Getting from earlier results to the effect of the trial being forecast involves several steps, and not every step applies to every trial. They include the observed phase 2 delta with its sampling error, a selection or winner's-curse correction, and retention or attenuation from phase 2 to phase 3, calibrated on precedent pairs. Design-change penalties, translation to a second co-primary endpoint and the reference arm for a head-to-head comparison complete the set. Anthropic's Clinical Trial Forecast skill names these steps in its report style guide, `prompts/STYLE_GUIDE.md`, in the anthropics/life-sciences repository.